# Design note: Claude Code hooks and managed settings added in February 2026

**Background.** A hook in Claude Code is an action tied to an event in a session. This note matches four additions to the design problems they address and records the version each one needs.

**Reacting to configuration changes.** Version 2.1.49 (February 19, 2026) added the `ConfigChange` hook event. It fires when configuration files change during a session. The release named two uses: enterprise security auditing, and optional blocking of settings changes. Blocking is therefore a choice made by whoever writes the hook.

**Preparing and cleaning up worktrees.** When an agent uses worktree isolation, it works in its own git worktree, a separate working directory of the repository. Version 2.1.50 (February 20, 2026) added `WorktreeCreate` and `WorktreeRemove`, a pair of events that enabled custom VCS (version control system) setup and teardown at the moments that isolation creates or removes a worktree.

**Choosing how a hook runs.** A hook can run a shell command. HTTP hooks, added in version 2.1.63 (February 28, 2026), offered an alternative: they POST JSON to a URL and receive JSON in reply instead of running a shell command. A team whose logic already lives in a web service can point a hook at that service's URL.

**Delivering managed settings.** Version 2.1.51 (February 24, 2026) made it possible to set managed settings through a macOS plist or the Windows Registry. The two mechanisms are platform-specific: plist for macOS, Registry for Windows.

**Minimum version.** A design that relies on all four additions needs 2.1.63 or later.